**Before I connect Control Plane to Claude: am I right that it only touches the organizations I allow, and that I won't be pasting secrets into the conversation?**

Right on both points, going by the Control Plane listing on the Claude marketplace. The connector acts only on the organizations that you grant at the time you connect it. Secret values come from one of two places: Control Plane generates them, or you enter them yourself in the Control Plane Console. The listing states that they are entered "never in the chat", so the conversation is the wrong place to type one.